# Glossary of terms in Claude's CMEK setup for Google Cloud KMS

These terms appear when you register a Google Cloud KMS key with Claude as a customer-managed encryption key (CMEK).

**Add key.** This button starts registration on both Claude Platform and Claude Enterprise. It collects a **Display name**, the provider (**Google Cloud KMS**) and the **Key resource name**. Claude Platform needs the provider only when its dialog box asks. On Claude Enterprise, the add is irreversible.

**Key resource name.** This field takes the key's full name, in the form `projects/<your-project-id>/locations/<region>/keyRings/<your-keyring-name>/cryptoKeys/<your-key-name>`.

**Organization label.** This is the label `anthropic-org-<ORGANIZATION_UUID>` with the value `true`, where the UUID is your Anthropic organization ID in lowercase. The dialog box displays it so you can compare it with your key before clicking **Add**. An unlabeled key fails verification. A key you already own qualifies once you add the label and then grant Anthropic's service account access.

**Verify.** On Claude Platform, this control sits next to each key in the **Encryption keys** list and returns **Connected** or **Connection failed**. Claude Enterprise runs its check after **Add** instead, and that check can last up to 30 seconds.

**Encryption key configured.** Claude Enterprise shows this on success. Data written from that point on is protected by your key, and users should hear which features changed.

**The encryption key couldn't be added.** Claude Enterprise shows this on failure. Find the cause, then try again.

**Standard data retention.** In an organization with legacy zero data retention (Legacy ZDR), you select this option for a workspace so that the **Encryption key** setting becomes visible. After **Save**, you click **Accept** on the data retention terms. Attaching the key to the workspace can't be undone.